A finance analyst named Daniel finds a budgeting skill active in his Claude account and is sure he never enabled it. He asks his organization's administrator, Nkechi, how it got there.

Nkechi checks the Claude Compliance API's activity feed for `claude_skill_auto_enabled`, returned as a `ClaudeSkillAutoEnabled` object. It is recorded when a skill is turned on for a member automatically, not by the member.

```
GET /v1/compliance/activities?activity_types[]=claude_skill_auto_enabled
```

The `user_id` field names the member the skill was turned on for, so she looks for Daniel's ID. The required `trigger` field gives the cause and has two values. "share" means that another member shared an eligible skill with him, either directly or through a group. The other value is "unspecified". If Daniel's entry shows "share", a colleague's sharing is what turned the skill on.